**Q: We'd prefer an open-source authorization server. Does Keycloak work, and can one entry cover our three MCP servers?**

Keycloak works as the authorization server for workload authorization grants (beta), the feature through which a self-hosted Claude Managed Agents server trades a signed JWT for an agent's OAuth access token. It does need extra setup. Listing three MCP servers in its entry is not supported, though: with Keycloak, the `urls` list under `agent_identity.wag.authorization_servers` holds the full URL of only one MCP server.

```yaml
agent_identity:
  wag:
    authorization_servers:
      - issuer: https://login.example.com
        urls:
          - https://mcp.example.com/tickets
```

Write that URL in full, including its path, as `https://mcp.example.com/tickets` shows.